An open-source maintainer is at a conference, far from her keyboard. She wants to start an automatic fix on a pull request and launch a review, using only the phone linked to the session on her desktop.

Remote Control, which drives a local Claude Code session from the Claude mobile app or claude.ai/code, supports both commands from mobile and web. They work from v2.1.345 with feature-flag fetching on.

```text
/autofix-pr
/ultrareview
```

Each one asks for a selection before proceeding. After `/autofix-pr`, she selects **Start auto-fix** when the app asks, then gives her instructions in the cloud session that starts. A cloud session runs on cloud infrastructure and not on her desktop. After `/ultrareview`, she selects **Run ultrareview** when Claude Code asks.